**Iterative refinement rests on observed behavior**

Iterative refinement of an Agent Skill bases each improvement on what an agent was seen to do, not on assumptions. It draws on three contributions. The developer provides domain expertise. Claude A, the instance that helps design the Skill, identifies what agents need. Claude B, the instance doing real work with the Skill loaded, reveals gaps through that usage.